**Building and deploying Lovable apps from Claude**

Someone who wants to create a Lovable project, iterate on it, inspect it and then deploy it can find a connector for that work in the Claude marketplace. Those four activities are what the marketplace entry says the connector supports, and the entry refers to the results both as projects and as apps. Listed under the name Lovable and added through the "Add to Claude" option, the connector is the Lovable MCP Server.